**Can I list any Claude model I like as a fallback for Claude Opus 5.6?**

No. Fallback models are a beta feature, and the models you name go in the request's `fallbacks` list, spelled `Fallbacks` in the C# and Go SDKs. In a Messages API request to Claude Opus 5.6 (`claude-opus-5-6`), every entry in that list has to be a permitted fallback model. Naming one that isn't permitted can make the request return a 400 error.

Don't assume that a list which worked on your previous model is still valid. The rule holds for every starting model, so check each entry as part of the migration. If you're moving from Claude Sonnet 5.6, for example, replace any Sonnet model you named as a fallback.